**Q: I'm scripting our org administration in TypeScript. Last time I looked, the SDK had nothing for connectors or the IP allowlist. Is that still true?**

That changed with version 1.19.0 of the Anthropic TypeScript SDK, released on 2026-12-09. It added three resources to the Admin API: Connectors, Connector Requests and Connector Request Blocks. It also added support for reading the IP allowlist and for replacing it, so a script can fetch the current list and write a new one.

Teams that use Claude Tag got something from 1.19.0 too: endpoints for the repositories and plugins of a Claude Tag Bundle. Upgrade to 1.19.0 or later to use any of these from TypeScript.